An event-ticketing concierge brings in a venue partner's MCP server partway through a conversation. The partner ships updates often, and the developer wants a booking chat to finish with the same set of tools that it started using, without keeping a private copy of the partner's tool list.

A September 22, 2026 beta on the Claude API handles this. It requires two headers together: `inline-tools-2026-09-15`, for defining tools in a mid-conversation system message, and `mcp-client-2026-09-15`, the MCP connector's beta header. With both set, the tool definition can be an MCP toolset, and the response records the tool list fetched from each server in an `mcp_tool_listing` block.

Sending that block back pins the list. The concierge therefore stores the `mcp_tool_listing` block from the response and returns it on the chat's later requests.